**Q: I thought Vambe was basically an online-store chatbot. Is it only for e-commerce?**

No. E-commerce and retail are one of four sectors described in the Claude Platform case study on Vambe, the Chilean conversational AI startup. There, Claude supports personalized product recommendations and real-time order assistance. Car dealerships use Claude-powered agents within WhatsApp to qualify leads and guide customers through vehicle selection, financing options and test-drive scheduling. Healthcare clinics use Claude for appointment scheduling, reminders and patient follow-ups, and some reduced no-shows by up to 60%. Educational institutions rely on the agents to guide prospective students through program discovery, enrollment and financial aid queries.